An assistant for a game studio's build pipeline has two ways to run commands. The developer supplied a Bash tool that runs on the build machine, and also enabled the Claude API's code execution tool. A script written through one tool turns out to be missing when the other tool looks for it.

This setup is a multicomputer environment. The code execution tool runs inside Anthropic's sandboxed container. Client-provided tools that run code, such as a Bash tool or a custom REPL, run in a separate environment that the developer controls. Files, variables and state stay in the environment that created them.

With both kinds of tool present, the wrong one can get called, or a call can assume shared state that doesn't exist. The fix is system prompt text that explains the separation and says which tool serves which purpose.